The `k12-lesson-differentiation` skill, which adapts an existing lesson into below, at and above proficiency-level versions, has an instruction for math lessons when the Learning Commons Knowledge Graph (KG) is not connected. Claude is to proceed from best knowledge and add a footer to the teacher plan. The footer reads: "Generated without the Learning Commons KG. Prerequisite grounding and misconceptions reflect general best practice."